The backend of a thrift-store pricing assistant has used the same Claude secret since launch, pasted into a shared team note. A new lead asks what would contain the damage if someone outside got hold of it.

Claude Platform's baseline for a Developer API key is to keep it in a secrets manager and rotate it on a schedule, so the shared note has to go. Two further controls limit a leak in different ways. An expiration caps how long a stolen key remains usable. It is chosen when the key is created and can't be changed afterward, so the team needs a new key, with 3 hours, 1 day, 7 days, 30 days or a custom date and time. IP allowlisting, which is in beta, restricts where a leaked key works. Any key suspected of leaking should be disabled or deleted in the Claude Console.